Why would the same model fail on Claude Platform on AWS while still answering on Amazon Bedrock (`bedrock-runtime`)? Anthropic operates the first and a partner operates the second, and partner-operated platforms decide their own retirement dates. Claude Sonnet 4.5 illustrates the split. Its retirement on November 30, 2026 covered Anthropic-operated platforms, where requests to it now fail, yet the model remained on `bedrock-runtime` in the deprecated state, in which a model still works but is no longer recommended.